# Manual test script: what a customer sees when linking

This script checks the linking experience for a Linked billing app, which uses the beta Claude Platform OAuth service to bill requests to a customer's organization. The approval page is where a person links and sets a spend cap, shown there as a monthly spend limit. Testing uses real money, because Anthropic charges the test user's organization.

**Case 1: status Testing, In review, or Not approved**

1. Open the approval page as a listed test user. Expect an amount field that starts at $50 USD and no **Continue without a limit** option.
2. Link with a cap of $20.
3. As an Admin or Billing member of that customer organization, open the Claude Console. Expect that the cap can't be removed or set above $50 USD.

**Case 2: status Active**

1. Look at the organization from case 1. Expect the $20 cap to be unchanged, because going live doesn't lift it. Raising or removing it now works.
2. Open the approval page as a new eligible customer. Expect an empty amount field and **Continue without a limit**.

**Case 3: a change to the live app is awaiting approval**

Run this case only alongside a planned change to the name, logo, homepage, or redirect URIs, since it restricts real customers.

1. Expect **Who can link** to read **Test users only** again.
2. Expect the **Test users** list to be visible with its earlier members, and confirm that you can add and remove people.
3. After Anthropic approves, expect the list to be hidden and any eligible customer to be able to link.

Skip case 3 if your organization has invoiced billing, because no change starts a review there.